**Do I have to resend `url` and `mount_path` when replacing the token on a GitHub repo mounted in a Claude Managed Agents session? Ruby.**

The rotation call below leaves both out and passes just the new `authorization_token`. It takes two steps in the Ruby SDK's beta API: list the session's resources to get the repository's resource ID, then update that resource.

```ruby
listed = client.beta.sessions.resources.list(session.id)
repo_resource_id = listed.data.first.id

client.beta.sessions.resources.update(
  repo_resource_id,
  session_id: session.id,
  authorization_token: "ghp_your_new_github_token"
)
```

Note that `listed.data.first` picks whichever entry comes first. If your session has more than one resource, look at each entry's `type` and `id` to be sure that you update the intended repository. A memory store entry in that list has no ID.